Forty student essays need checking against one long grading rubric, and Lucía's school app sends the Claude API a separate request per essay. She has marked the rubric in the system prompt for reuse. She wonders whether to launch all forty at the same instant or hold thirty-nine back until the first finishes.

The timing of prompt caching settles it. The prefix is the text from the start of the request through the block marked with `cache_control`. When that prefix isn't in the cache yet, the API processes the entire prompt and writes the prefix to the cache as Claude starts replying. Other requests with the same prefix can read the cache only from that moment on.

Lucía therefore sends one essay first and releases the rest once that reply begins. She doesn't need to wait for it to end, but requests sent earlier have nothing to read.